To arrive at a company's weighted average cost of capital (WACC), a worksheet can end in a table giving the weight, cost and contribution of equity and of debt. Three blocks feed that table. Cost of equity draws on a 10-year Treasury risk-free rate, a beta measured on five years of monthly data, and an equity risk premium. Cost of debt moves from credit rating and pre-tax cost through the tax rate to an after-tax cost. A capital structure block sits between these and the final table. This four-block layout is the WACC sheet template of the `dcf-model` skill in Anthropic's financial-services GitHub repository.